**Combining code execution with the newer web tools**

*Our analytics agent on the Claude API uses an older code execution version to process files and draw charts. I upgraded search to `web_search_20260318` and now the request is rejected. Can't the two be used together?*

They can, but the versions must be compatible. The API rejects older code execution versions alongside web tools dated `_20260209` or later. When your application needs code execution for its own purposes, such as data analysis, file processing or visualization, include `code_execution_20260120` or later next to those web tools:

```json
{
  "tools": [
    { "type": "web_search_20260318", "name": "web_search" },
    { "type": "web_fetch_20260318", "name": "web_fetch" },
    { "type": "code_execution_20260120", "name": "code_execution" }
  ]
}
```